Can an auditor in Claude Enterprise view the organization's connectors and its IP allowlist using the same key scope? Yes, through beta endpoints. The IP allowlist read endpoint is in beta, and so are the Connectors API `GET` endpoints, all of which fall under the audit scope. The Enterprise Admin API key needs `read:org_audit` for this, a read-only scope intended for security audits.